**Where the email-agent demo keeps the user's personal profile**

Someone trying the email-agent demo from the anthropics/claude-agent-sdk-demos repository starts with a blank personal profile, and the intended way to complete it is to ask the agent to fill it out. The placeholder says so in its only line, a Markdown heading with nothing beneath it:

```markdown
# Personal Profile - Ask the agent to fill this out
```

This placeholder sits in the demo's `agent/data` directory under the name `PROFILE.MD`, so its full path from the repository root is `email-agent/agent/data/PROFILE.MD`.